**One acceptance for EFS and Enterprise Data Controls**

The terms shown during Enterprise Frontier Safeguards (EFS, in beta) setup on Claude Platform are a single set that covers EFS and Enterprise Data Controls together. Acceptance is a step that the company can't undo itself. The order to follow is:

1. Review what getting access changes for the company's linked organizations.
2. Confirm the program requirements.
3. Accept the terms.